**Passing an agent ID to a Claude Managed Agents session in Go**

*Have agent ID. How does it go into the session params?*

Wrap it in the agent union type. In the Anthropic Go SDK, a Claude Managed Agents session is started with `client.Beta.Sessions.New`, whose parameters are `anthropic.BetaSessionNewParams`. Its `Agent` field is of type `anthropic.BetaSessionNewParamsAgentUnion`, and the `OfString` variant carries a plain ID string:

```go
Agent: anthropic.BetaSessionNewParamsAgentUnion{
    OfString: anthropic.String(agent.ID),
},
```

Here `agent` is the value returned by `client.Beta.Agents.New`. In production you would substitute the ID that you stored at setup, again wrapped in `anthropic.String`. If the session needs a specific version of the agent, switch to the typed `OfBetaManagedAgentsAgent` variant, named `OfBetaManagedAgentsAgents` in Go SDK 2.16.0 and earlier.